Amara, a technical writer, maintains a set of instructions that helps Claude edit Word documents for her department. It works, though not smoothly, and she wants an orderly way to improve it.

An iteration workflow for exactly this appears in the skill-creator skill, part of Anthropic's anthropics/financial-services repository on GitHub. It applies to any skill, a package made of a SKILL.md instruction file and optional bundled resources such as scripts, references and assets. The workflow has four steps:

1. Use the skill on real tasks.
2. Notice struggles or inefficiencies.
3. Identify how SKILL.md or bundled resources should be updated.
4. Implement changes and test again.

Amara starts by running her skill on actual department documents and noting where the work stalls. She then decides whether the fix belongs in SKILL.md or in a bundled file, makes the edit and retests.